Memory store, memory and memory version requests from a `limited` Claude Managed Agents sandbox (beta, header `managed-agents-2026-04-01`) have two dedicated 403 messages. A request that fails because another organization owns the API key gets one starting `This credential's organization is not allowed from this sandbox or network.` Any other such request that makes a change gets one starting `Requests sent from a sandbox with restricted network access are not allowed to create, change or delete memory stores or memories.`